**Q: Our stack calls `bedrock-mantle` on Amazon Bedrock. How do we reach Claude Sonnet 5.6 from there?**

Start by checking the list of models that `bedrock-mantle` supports. If Claude Sonnet 5.6 isn't among them, call the `bedrock-runtime` endpoint instead. That endpoint offers the `InvokeModel` and `Converse` APIs, and the Bedrock ID `global.anthropic.claude-sonnet-5-6` is for `bedrock-runtime`.

Do one more check before you change endpoints: confirm support for the features your application uses. Token counting is an example. If your code counts tokens, verify that the feature is supported on `bedrock-runtime` before you move traffic to Claude Sonnet 5.6 there.